Felix's company reaches Claude through Claude Platform on AWS, and his shell holds AWS credentials rather than an Anthropic API key. He wants to see the workspace's dreams and doesn't know where to point the request.

On Claude Platform on AWS, the beta List Dreams call goes to a regional host and is signed with AWS Signature Version 4 using curl's `--aws-sigv4` and `--user` options. The example also sends the session token, the workspace ID, the API version and the beta header:

```bash
curl https://aws-external-anthropic.$AWS_REGION.api.aws/v1/dreams \
    -H 'anthropic-version: 2026-10-21' \
    -H 'anthropic-beta: dreaming-2026-04-21' \
    --aws-sigv4 "aws:amz:$AWS_REGION:aws-external-anthropic" \
    --user "$AWS_ACCESS_KEY_ID:$AWS_SECRET_ACCESS_KEY" \
    -H "x-amz-security-token: $AWS_SESSION_TOKEN" \
    -H "anthropic-workspace-id: $ANTHROPIC_AWS_WORKSPACE_ID"
```

Felix fills in his region, keys, token and workspace ID.